Progress updates and interleaved thinking serve different display needs on Claude Platform. Progress updates suit an interface that should give users a status line between Claude's tool calls with no reasoning on screen. Interleaved thinking is the reasoning Claude does about a tool result before its next step, so displaying it puts reasoning in front of users, which such an interface is meant to avoid.